**A prompt appears even though Bash is fully allowed**

Shell writes to the Anthropic profile store or the host credentials file bring up a prompt in Claude Code even when Bash as a whole is allowed. Claude Code's file tools refuse both files outright, and version 2.1.287 (October 1, 2026) stopped the shell from writing to them unprompted in two cases: whole-tool `Bash` allow rules and allowing hooks.